**Before and after Claude Cowork: two HubSpot projects compared**

Claude Cowork gives Claude access to local files and lets it complete tasks autonomously. In a Q&A published by Anthropic, two HubSpot leaders described what a specific piece of work cost them before Cowork and what changed afterward.

| | Internal AI enablement hub | Business Requirements Document (BRD) |
|---|---|---|
| Who described it | Tim B., Principal AI Technical Specialist | Jon Blackwell, Manager, Business Systems |
| Main obstacle before | Infrastructure rather than content: something polished and gated for non-technical writers meant filing requests, learning new tools, or producing something that looked DIY | Reviewing handwritten notes, comparing versions across the team, and coordinating reviews |
| Cost before | Uploading docs manually and re-establishing context every session, which Tim B. called the bigger hidden cost | Days or weeks of overhead before the real work could begin |
| With Cowork | Everything lives in one local folder for the entire build | Custom document-formatting skills produce a first draft before the kickoff meeting |

Tim B. built the hub for HubSpot's blog team and summed up the effort as "One person, one session, three hours with rave feedback the same week." By Tim B.'s account, the quality was far better than it would have been without Cowork, and a multi-week project involving multiple teams now typically shrinks to a few hours.

Blackwell's team changed the order of the work. "Now, the BRD shows up to the kickoff meeting before we do," Blackwell said. The formatting skills were built specifically for how the team works. Once a project is underway, the team adds meeting transcripts and new inputs to the Cowork session, and the document evolves with them.